**Adding Claude API access to a Rust project**

A Rust developer who wants to call Claude models can use an official client library, which currently carries a beta label. Setup means bringing in `tokio` with two features enabled, `macros` and `rt-multi-thread`, alongside the client package from crates.io. That package, the Rust SDK for the Claude API, is named `anthropic`.

```bash
cargo add anthropic
cargo add tokio --features macros,rt-multi-thread
```